**Q: I add "remember to run the tests" after each round of tool results, so old copies pile up in the history. Shouldn't I prune the duplicates?**

Keep them. Claude API prompt caching is a prefix match, so deleting an earlier reminder changes the bytes at that point and invalidates everything after it. What you have is the cache-safe pattern for integrations that don't use the `mid-conversation-system-clear-at-2026-08-21` beta: each reminder goes in as a text block after the `tool_result` blocks in the user message, and every earlier copy stays where it is. If you later adopt that beta on a model that supports mid-conversation system messages, a system message with `clear_at: "next_user_message"` gives a turn-scoped reminder, and it also stays in the transcript.